`type` in a server definition of the beta MCP connector currently accepts a single value, `url`. It is one of four string properties that describe a remote Model Context Protocol (MCP) server inside the `mcp_servers` array of a Claude Messages API request. Along with `type`, the properties `url` and `name` are required, while `authorization_token` is optional.

```json
{
  "type": "url",
  "url": "https://example-server.modelcontextprotocol.io/sse",
  "name": "example-mcp",
  "authorization_token": "YOUR_TOKEN"
}
```